**Three questions before typing an `ant` request**

Is the value a single number, string or small object, such as a token limit or `{id: claude-opus-5-6}`? Put it in a flag. Does the body span many lines or nest deeply? Supply it as a JSON or YAML document on stdin, provided you trust its author like your own command line, since it can point at any file you can read. Does a string or binary field need the contents of a local file? Use an `@file` reference, a quoted path such as `"@./prompts/researcher.txt"`. These are the request body inputs of `ant`, the CLI for the Claude API.